`user.message` sends a user's text to a Claude Managed Agents session through `POST /v1/sessions/{id}/events`, and it is ordinarily queued for processing in order. A session idle with `stop_reason: budget_reached` refuses it. Because the message would start new work, the response is a 400 naming the settle events that are still accepted: `user.tool_confirmation`, `user.tool_result`, `user.custom_tool_result` and `user.interrupt`. Continuing the session requires updating its budget instead.